**Q: If a customer sounds unhappy on a call or mentions a missing feature, does Attention pass that along to other teams?**

Yes, in both cases. Attention's AI sales platform routes intelligence across teams based on what Claude finds in conversations. When Claude detects a sentiment or keyword that signals churn risk, meaning the customer might leave, an alert goes to the Customer Success team. When a customer mentions a feature gap, the system extracts that snippet and sends it to the product team's tracking system.

According to Anthropic's case study on Attention, this does not rely on fixed keyword rules. The work is divided: Claude interprets the conversation, and Attention's platform routes the result.